**Questions to ask before turning on thinking in an existing agent**

Does the code assume a fixed order of blocks in a response? Does it keep only the text or tool calls when it stores Claude's reply? Does it ever go back and alter older messages? A yes to any of these means a Claude API tool loop isn't ready for thinking, where reasoning blocks can be absent, must go back unchanged and depend on prior content. The fixes are the three habits of a thinking agent: read blocks by type, return each response whole, and only add to the history.